After connecting Wiley's Scholar Gateway (Beta) in Claude, signing in to Claude Code with that same account and restarting, a user will want to see that the connector carried over. The place to look is the claude.ai part of the list that this Claude Code command opens:

```
/mcp
```

When Scholar Gateway is missing from view there, the option to choose is "Show unused connectors", found at the end of the claude.ai entries.